**An old experiment came back on resume**

Last week Sibusiso, a site reliability engineer, experimented with a Claude-written spinner decoration in Claude Code. Today he resumed that session to finish an incident write-up, and the decoration appeared again with no prompt. He also plans to resume the same session from a script.

The decoration is a mod, a Claude Code plugin whose code runs on events (v2.1.287 or later). It sits in the session's mods folder, which is `~/.claude/dev-mods/` followed by the session's ID. When a session is resumed, the mods already in that folder can load without asking. This holds for an interactive resume and for a resume with `claude -p`, so his script is affected too.

To keep the mod from loading when he resumes, Sibusiso deletes that mod's directory from the session's mods folder.